**Q: We're planning a four-person layout on the Zoom Video SDK for Web with every tile at 720p. If the device supports HD, there's no cap on simultaneous HD streams, correct?**

No, there are caps. The Video SDK Web reference in the partner-built Zoom plugin gives two concurrent HD limits: at most 2 concurrent 720p subscriptions, and at most 1 concurrent 1080p render. A subscription here is a request for a participant's video at a given quality, such as `await stream.attachVideo(userId, VideoQuality.Video_720P)`.

Four tiles at 720p would therefore exceed the limit of 2. Among its rendering best practices, the same reference suggests considering lower quality subscriptions for non-active speakers, and it marks `VideoQuality.Video_360P` as recommended for most cases.